**One rule set, two formats: database strings for self-hosted Claude Managed Agents**

The servers of self-hosted Claude Managed Agents reach their database through connection strings, written either as a URL or as space-separated `key=value` pairs. After an upgrade from any release, the server starts only if every string satisfies the rules below. Some rules cover both formats, and some belong to one.

*Both formats.* A host has to be discoverable. It can appear in the string, in the string's PostgreSQL service file, or in the `PGHOST` variable. Ports come as one value in total or as one value for each host, so three hosts with two ports is invalid. The username can't contain `:`. TLS is configured with the `sslmode` parameter instead of `ssl`. The text `password=` must not sit inside another value.

*URLs.* A password written in the URL goes after the username. The query, which is everything after `?`, must not give a different user, password, host, port, or database from the rest of the URL. When the two parts disagree, the query's value stays and the other is deleted.

*`key=value` strings.* The password belongs in the `password` key. If another key follows `password` or `sslpassword`, the password needs single quotes, and each quote or backslash inside it needs a backslash in front. For the password `it's\ok`, that gives:

```text
host=db.example.com user=cma password='it\'s\\ok' sslmode=<mode>
```

Here `sslmode` comes after `password`, which is what makes the quotes necessary.

The third permitted place for a password is the `PGPASSWORD` variable, which keeps it out of the string.